# Configuration review: console settings that do less in the terminal than expected

An administrator submitted these Enterprise Admin Console settings (**Organization settings > Desktop 3P**) for a team that uses Claude Code in the terminal. The reviewer's comments follow each one.

**Allowed egress hosts: Package managers and Public web pages (web fetch).**
Both are object entries, and Claude Code in the terminal ignores object entries. Because the list holds nothing else, the sandbox isn't turned on, and Bash commands can reach every host. List the hosts themselves, and leave out `*`, since a list containing that entry has no effect in the terminal.

**Managed MCP servers: one entry with no Tool policy, added so that developers get the server.**
Claude Code doesn't add managed entries in the terminal. It takes each entry's **Tool policy** and applies it to a plugin's MCP server with the same name or URL.

**Organization plugin settings: a tool set to Blocked on a server with that same name.**
Normally **Blocked** stops Claude from using the tool, and **Ask each time** prompts first, on the plugin's server with that **Server name**. Here the same-named managed entry takes over, and only its **Tool policy** counts even though it has none. Move **Blocked** to the managed entry.

**MCP tool call timeout: set.**
This works, and it sets the default time limit for an MCP tool call.

**OTLP endpoint and Desktop telemetry export level: both set.**
The OTLP fields send OpenTelemetry data to your collector. The export level has no effect in the terminal.

**End-user attribution: off.**
This **Appearance** switch does apply, so `enduser.id` is omitted from what the collector receives.